**Q: I develop my Claude Agent SDK review job on a laptop full of MCP servers and personal settings, then deploy it to a cron box. How do I make sure the two environments don't behave differently?**

Copy two `ClaudeAgentOptions` settings from the Claude Cookbook's scheduled repository reviewer, which uses the Python SDK:

```python
strict_mcp_config=True,
setting_sources=[],
```

`strict_mcp_config=True` limits the session to the MCP (Model Context Protocol) servers that the options declare, which for this reviewer is none. Without it, servers configured on the machine or account attach to the session, and their tool definitions enter every request. `setting_sources=[]` keeps the run off the machine's filesystem settings, so the laptop and the cron box behave the same. The empty list also keeps the reviewed repository's own `.claude/settings.json` and `CLAUDE.md` out of the session.